**Q: My `dict[str, float]` field always comes back as `{}` from Claude structured outputs. No exception, nothing. Is my prompt bad?**

The schema explains it. With structured outputs, which hold Claude's response to a JSON schema, the Claude Python and TypeScript SDKs send a dictionary field as an object with no keys. That applies to `dict[str, float]` in Python and `z.record()` in Zod. The field therefore comes back as `{}`, and no error is raised.

If you know the keys, list them explicitly. Otherwise use an array of `{key, value}` items:

```json
{
  "type": "array",
  "items": {
    "type": "object",
    "properties": {
      "key": {"type": "string"},
      "value": {"type": "number"}
    },
    "required": ["key", "value"],
    "additionalProperties": false
  }
}
```